Claude Desktop on third-party (3P) is the version of Claude Desktop that sends model inference through a provider the organization configures. It serves organizations that route Claude Desktop through their own inference provider. The Claude changelog described it this way on Dec 10, 2026, when announcing additions to the built-in Microsoft 365 connector that were available in this version.